No charge applies when a Claude user wants Claude to search biomedical literature through this integration, and that holds for every Claude user. The underlying database is a public resource that the U.S. National Library of Medicine provides for free. The no-cost integration that links Claude to that database is the PubMed connector.